A directory sync script, one that copies members and roles into a Claude Console organization from an identity provider, an HR system or another system, can affect the organization's admins. If the credential it sends to the Admin API can manage admins, the script can remove them or take away their admin role. Check how the script treats admins whenever its credential has that ability, as an API key can once the exception for API keys is on.